**Q: I assumed EvenUp only uses Claude inside the product it sells to law firms. Its own staff aren't on it, right?**

They are. EvenUp, the company that makes an AI platform for personal injury law firms, uses Claude internally as well as in its product. Anthropic's customer case study on EvenUp reported that more than 200 EvenUp employees were using Claude Enterprise, Anthropic's offering for putting Claude to work across an organization. It also said that Claude Code was spreading through EvenUp's engineering organization. That internal use is in addition to the customer-facing platform, where Claude models do the reading, extraction and reasoning on case records, and EvenUp adds personal injury data, domain expertise and automated workflows on top.